An operations manager at a contract research firm must assign owners to the administrative chapters of a new study document, such as monitoring, record keeping and publishing results. The clinical-trial-protocol skill, a Claude Code skill in Anthropic's anthropics/healthcare repository, gathers these in Section 10 of its fixed table of contents. Subsection 10.1, Regulatory, Ethical, and Study Oversight Considerations, has twelve parts:

```
10.1.1 Informed Consent Process
10.1.2 Study Discontinuation and Closure
10.1.3 Confidentiality and Privacy
10.1.4 Future Use of Stored Specimens and Data
10.1.5 Key Roles and Study Governance
10.1.6 Safety Oversight
10.1.7 Clinical Monitoring
10.1.8 Quality Assurance and Quality Control
10.1.9 Data Handling and Record Keeping
10.1.10 Protocol Deviations
10.1.11 Publication and Data Sharing Policy
10.1.12 Conflict of Interest Policy
```

Section 10 then closes with 10.2 Additional Considerations, 10.3 Abbreviations and 10.4 Protocol Amendment History. The manager can plan assignments against these numbers, since Step 2 of the skill directs Claude to use the outline exactly.